A middle school math teacher has fixed a confusing instruction in one of the skills in anthropics/k12-teacher-skills, the GitHub repository that holds the agent skills included with Claude for Teachers. She opens her first pull request there, sees an automated comment asking for a signature, and wonders whether she can skip it.

She cannot. The repository's CONTRIBUTING.md says that a contributor must sign Anthropic's Contributor License Agreement (CLA) before a contribution can be accepted. The CLA bot, the automated account that left the comment, prompts each contributor on their first pull request. To sign, she replies to the bot's comment. The requirement is one-time per contributor, so when she returns next term with a second improvement, she does not have to sign again.